API version `2026-10-21` of the Claude API is first used by version 2.0.0 of the Anthropic Ruby SDK. Every request to the Claude API uses some API version. With the Ruby SDK, that version is the one that was current when the installed major version of the SDK was released. Moving to a new API version therefore means upgrading the gem to a new major version.